Cortellis CMC Intelligence is a listing in the Claude marketplace on claude.com. It is an MCP (Model Context Protocol) connector, meaning it links Claude to an outside source of information. The source in this case is Clarivate's human-curated global regulatory CMC content, where CMC stands for chemistry, manufacturing and controls. The connector is powered by Clarivate's Cortellis CMC Intelligence, and the listing describes its output as "Trusted regulatory CMC insights."